**I set `E2E_REPLY_DIR` in my test script, yet the reply files never show up and there's no error anywhere. What am I missing?**

The runner process needs the variable too. When you test a Claude Code self-hosted environment (public beta on Team and Enterprise plans), the capture Stop hook writes each turn's final reply under `E2E_REPLY_DIR`, so export it wherever you start the runner, such as the systemd unit, pod spec, or CI step. The test script requires it as well.

The silence comes from this line in the hook:

```sh
[ -n "${E2E_REPLY_DIR:-}" ] && [ -d "$E2E_REPLY_DIR" ] || exit 0
```

If the variable is unset, or the directory doesn't exist, the hook is a no-op and exits 0.